**Why an allowed endpoint can still return too much**

If Claude is permitted to call an API endpoint, that endpoint returns whatever records the connected account is entitled to see. Limiting the calls doesn't filter the results. To control the data, narrow the account's permissions in the tool; to control which endpoints get called, use the host, path, and method restrictions on the credential in Claude Tag, Anthropic's way of working with Claude in Slack. The two controls cover different things, so the endpoint limits belong on top of a scoped account and never in place of one.